"It works, but it's thin," says the founder of a podcast-hosting startup, looking at the listener statistics page that her app generated through the Claude API. The prompt behind it dates from an earlier Claude generation and has just been pointed at a current Claude model.

One fix in Anthropic's migration advice is to frame the instruction with modifiers, meaning added words that request more quality and more detail. Such words can improve what current Claude models produce. The bare version of the prompt reads:

```text
Create an analytics dashboard
```

The version with modifiers reads:

```text
Create an analytics dashboard. Include as many relevant features and interactions as possible. Go beyond the basics to create a fully-featured implementation.
```

The task is identical in both. The two extra sentences tell Claude how ambitious the result should be.